Paused agents in self-hosted Claude Managed Agents can end up where the console has no way to resume them. To avoid that, resume every paused agent you want to run again while risk detection, which can pause agents automatically, is still enabled on the server. Only then disable the feature in the settings file with `serve: false` under `risk_detection`.